A two-person studio building a language-learning chatbot on the Claude API trusted only its office address, and then its internet provider changed that address. Both founders are admins, both are blocked from the Claude Console, and neither had selected **Allow admins to access this settings page from any IP address**.

Under IP allowlisting (beta), the usual recoveries are reconnecting from a listed network, asking an admin or owner on a listed network to add the address, or fixing the list remotely when that checkbox is selected. None is open to the studio.

When no admin or owner can reach the settings page, the last resort is to contact Anthropic support at support.claude.com and ask it to turn off the allowlist. The same route applies to a Claude Enterprise organization when no owner or primary owner can reach the page.